An accepted connect token is a good sign for a Claude Enterprise MCP tunnel, but it leaves three things unproven: a current connection, a correct domain, and a correct certificate. A test with a real tool call is the next step whenever the server has a connector. The evidence of acceptance is `relay authenticated` in the tunnel client's log. Expect your route names on those lines, and expect `at capacity` not to appear. For research preview tunnels, this applies from release 3.0.0.